Organizations on Claude's Team and Enterprise plans, provided that they are eligible, have access to a quicker way of saving from Claude to SharePoint and OneDrive, in which the Claude app can supply the contents of the file. Anthropic's Claude changelog lists the capability as generally available for those organizations and refers to it as faster file saving.